A TypeScript agent that browses with Claude has to close its browser driver itself, because the Anthropic SDK's runner never does. Putting `await browser.close()` in a `finally` block handles that, while `for await` in the `try` block reads each message. The driver operates the browser for the beta browser toolset, and the call that runs the loop is `toolRunner`:

```typescript
import Anthropic from "@anthropic-ai/sdk";
import { ExampleBrowser } from "example-browser-provider"; // placeholder

const client = new Anthropic();
const browser = new ExampleBrowser();
try {
  const runner = client.beta.messages.toolRunner({
    model: "claude-opus-5-6",
    max_tokens: 1024,
    tools: [browser],
    messages: [{ role: "user", content: "Visit example.com and summarize the page." }]
  });
  for await (const message of runner) {
    console.log(message);
  }
} finally {
  await browser.close();
}
```

`ExampleBrowser` and its package stand in for a real provider's.